At a travel startup, Omar has already built an assistant with LangChain, and a teammate has built another with LiveKit Agents. Both want their existing agents to gain email abilities inside the frameworks they already use.

The matching component is `agentmail-toolkit`, one of six in the AgentMail plugin in the Claude marketplace. It adds AgentMail tools to agent frameworks using the AgentMail Toolkit, in TypeScript or Python. The listing says to use it for Vercel AI SDK, LangChain, OpenAI Agents SDK, LiveKit Agents or MCP adapters. Since LangChain and LiveKit Agents both appear there, Omar and his teammate can rely on the same component for their two projects. AgentMail is the plugin that gives an agent its own email address, separate from the user's mailbox, with the ability to create inboxes and to send and receive email.